**Q: Policy changed mid-session and now our own plugin can't register its tools in Claude Code. Why, and what clears it?**

Restarting the session clears it. The sec-default mod lets an organization's plugin that sits in the `user` tier keep its name at `tool.register` when the plugin's id is one that managed `enabledPlugins` turn on, and the mod hears that id at the plugin's admission. Some loads seat the mod afresh while other plugins stay seated, which a policy change mid-session can cause. After such a load, the organization's own `user`-tier plugin is refused its name until the session restarts.